`claude-mythos-preview` is the only identifier for Claude Mythos Preview: it is the full ID, and the model has no alias. Its status is Deprecated, with the retirement date still TBA (to be announced). This holds on the Claude API, Claude Platform on AWS, Claude Models on Google Cloud (Anthropic managed) and Microsoft Foundry. Amazon Bedrock and Claude Models on Google Cloud (Google managed) set their own schedules.